**I'm moving over from the single computer tool. Where do `display_number` and `enable_zoom` go in the toolset entry?**

Neither has a place there. `display_number` and `enable_zoom` are single-tool options, and they are not fields of the computer toolset entry in the Claude Messages API. An entry with type `computer_toolset_20260801` carries exactly three fields: `type`, `configs` and `cache_control`, of which the last two are optional. It has no `name` either.

For zoom, the toolset uses `configs`, its object of per-member overrides: the setting is `configs.zoom.enabled`. Zoom is enabled by default along with every other member, so a request that wants it available needs no zoom setting at all. Leave both single-tool options out when you write the toolset entry.